A board-game rules helper sends a thick rulebook that players consult on and off through the evening, plus a description of the current round that matters for only a few minutes. Its developer wants the rulebook cached longer than the round.

On the Claude API, giving blocks different TTLs (cache lifetimes) requires explicit `cache_control` markers on those blocks. Automatic caching, the single top-level field, cannot assign per-block lifetimes. Order also matters: entries with the longer TTL must appear before shorter ones, so a 1-hour entry comes before any 5-minute entries.

```json
"system": [
  {"type": "text", "text": "<rulebook>", "cache_control": {"type": "ephemeral", "ttl": "1h"}},
  {"type": "text", "text": "<current round>", "cache_control": {"type": "ephemeral"}}
]
```

The second marker has no `ttl` and takes the 5-minute default. Swapping the two blocks would break the ordering rule.